**Why a vault credential may not match an MCP server in Claude Managed Agents**

When an agent in Claude Managed Agents should authenticate to an MCP server, the stored credential is found by URL, so small differences between two addresses decide whether it applies. Uppercase versus lowercase in the host, a written-out default port or an extra trailing slash cause no mismatch, since both addresses are normalized first. A changed path, subdomain or non-default port breaks the match. The two values being compared are the agent's `mcp_servers[].url` and the vault credential's `mcp_server_url`.